**Caught an exception mid-download? Don't forward its message**

A driver for Claude's browser toolset (beta in the Anthropic Python and TypeScript SDKs) may catch an exception when a file fails to download. Passing the message along is tempting, but it can carry the URL or the path. Report the failure with constant wording instead, for instance "the download did not complete". That wording goes in `error` on the `download_failed` state change, which is how the driver signals the failed download.